The `model` field in Anthropic's commerce-agents repository is a string in the config. Both role configs have `model` and `memory_model`, and the merchant config also has `analysis_model`. The SDK runtimes copy the model into their options, and the manifests set it as `model.id` in `agent.yaml`. Since the runtimes read only the Claude version from the id, switching platforms is a config change. Id grammar differs by platform, so each id should be confirmed against that platform's catalog.

```
Shopping config   model, memory_model
Merchant config   model, memory_model, analysis_model
agent.yaml        model.id
```